One of three servers refuses to answer Kwame's stock ticker when it runs in Claude. The browser console shows a Content Security Policy error for that host only, although he remembers adding it to his allowlist. Looking again, he sees that he typed the bare hostname.

The ticker is an MCP App, an interactive interface in Claude's conversation, and the origins it may use are declared in `_meta.ui.csp`. Each entry should start with its scheme, such as `https://` or `wss://`. In `connectDomains` and `resourceDomains`, Claude drops an entry it can't read and applies the remaining ones. A request to a dropped origin then fails with a Content Security Policy error in the browser console, which fits Kwame's single failing host.

He should rewrite the entry in full, for example `https://api.example.com`, using `wss://` for a WebSocket origin.